**Q: I'm new to Linux audio. Before running my Zoom Video SDK app, how do I start PulseAudio without launching it again if it's already going?**

Use a single line that checks first and starts only when needed. The Zoom plugin's Linux PulseAudio guide, part of the video-sdk skill in the anthropics/knowledge-work-plugins repository, gives this command:

```bash
pulseaudio --check || pulseaudio --start
```

`pulseaudio --check` tests whether PulseAudio is running. The `||` operator runs `pulseaudio --start` only if that check fails, so an instance that is already running is left alone. The guide lists this as the second configuration step for the Zoom Video SDK for Linux, after creating `~/.config/zoomus.conf`.